**Q: Hi! This is my first Zoom Video SDK app for the Mac, and the permission pop-ups all seem fine on my development laptop. Is there anything else I should test there?**

Test them on a clean machine as well. The macOS Video SDK skill in the partner-built Zoom plugin for Claude gives this as an important note: "Validate entitlement and privacy prompts on clean machines." The check relates to one of the skill's prerequisites, which calls for audio, video and screen permissions together with entitlement checks. So the skill's recommended place to confirm that entitlement and privacy prompts behave correctly is a clean machine. You can find the note in `skills/video-sdk/macos/macos.md` within the plugin.